A hobbyist named Tomás has written a function that prints his agent's system messages to a little status display on his desk. He stalls on the last line: must the function hand back an approval, or some decision, so the agent knows what to do next?

It doesn't need to. His function is a `Notification` hook in the Claude Agent SDK, a callback that receives system notifications from the agent. `Notification` hooks don't modify agent behavior, so the callback simply returns an empty object, `{}`. This holds in both Python and TypeScript. The Python version reads the human-readable `message` field and ends there:

```python
async def notification_handler(input_data, tool_use_id, context):
    print(input_data.get("message", ""))
    return {}
```

Blocking an action belongs to a different event. A `PreToolUse` hook, which runs before a tool call, can return `permissionDecision: "deny"`.